**Handling base64 images, long logs and full documents in an MCP App**

Base64-encoded images, extensive logs and the full text of documents can push a tool result past about 150,000 characters. In claude.ai and Claude Desktop, when Claude's code execution sandbox is active, a result that large reaches the MCP App (the app tied to a Model Context Protocol tool call) as a file pointer, and nothing renders. Leave such blobs out of the first response and send previews or identifiers in their place. Then offer a second, separate tool that returns the complete item on request. This practice is called deferring heavy content.